Anthropic Interviewer is a research survey tool from Anthropic. It runs on three Claude plans: Claude Free, Claude Pro and Claude Max. A person on one of those plans takes part by answering questions in an interview session, and Anthropic collects the responses for research. The tool is not currently available for Anthropic's commercial products, such as Claude for Work and the Anthropic API.